**Checking a chart against web sources (Claude Agent SDK, Python)**

Research material often includes charts, and what a chart shows can be validated or placed in context with current information from the web. A Claude Cookbook example on `claude-opus-5-5` does this in two turns: the agent first analyzes a PNG chart file, and a second prompt sends it to search for supporting news or data. The image step relies on the `Read` tool, which handles images and documents, and the search step relies on `WebSearch`. Both are enabled through the `allowed_tools` option:

```python
from claude_agent_sdk import ClaudeAgentOptions

options = ClaudeAgentOptions(
    model="claude-opus-5-5",
    allowed_tools=["WebSearch", "Read"],
)
```